Support for various AI models, easy system prompt updates and room to experiment with different data implementations were the aims of the architecture that Law&Company built in South Korea. The early architecture work was the part that took significant effort. Adding Claude to the framework afterward was straightforward, according to Anthropic's case study, and the team kept fine-tuning Claude's system prompts to meet its own performance standards. The product built on this architecture is SuperLawyer, the company's AI legal assistant.